**Q: I assumed `permissionMode: "acceptEdits"` would auto-approve my MCP tools in the Claude Agent SDK. It doesn't seem to. Should I switch to `bypassPermissions`?**

Neither mode is the preferred route for MCP access. `permissionMode: "acceptEdits"` auto-approves only file edits and filesystem Bash commands, so MCP tools aren't covered. `permissionMode: "bypassPermissions"` does auto-approve MCP tools, but it also disables most other safety prompts, which is broader than necessary.

Use `allowedTools` instead. A wildcard entry grants exactly the MCP server you want and nothing more:

```typescript
allowedTools: ["mcp__github__*"]
```

That TypeScript line approves all tools from the server registered as `github`. In Python, pass `allowed_tools=["mcp__github__*"]` to `ClaudeAgentOptions`.